Several members of a Model Context Protocol (MCP) Interest Group have an add-on idea that they cannot yet describe precisely. They have been passing prototype code around in private forks, unsure whether they must finish a formal proposal before trying anything together.

They do not have to. A Specification Enhancement Proposal (SEP) is a proposal to enhance the MCP specification, and one of them, SEP-2133, covers this case: it allows any Working Group (WG) or Interest Group (IG) to experiment with an extension in an `experimental-ext-` repository ahead of a formal SEP. The group can do its prototype work in such a repository first and turn to the SEP guidelines when it is ready to write a proposal. Starting an experimental extension is one of four ways to participate named in the MCP roadmap last updated on 2026-11-16.